**Should I turn citations off to save on output?**

*A teammate says that every passage Claude echoes back in a citation is counted as generated output. We send `search_result` blocks through the Messages API.*

Your teammate is mistaken about that field. When Claude cites a search result, it returns a `search_result_location` citation, and the `cited_text` inside it is not counted toward output tokens. That matters because `cited_text` holds the full text of every cited block, so a search result written as one big block returns all of its text with each citation. The quoted text is therefore no reason to disable citations. If you would like shorter quotes for display, break the search result's `content` array into smaller text blocks.